**What to grep for in a stamp-auction researcher**

An auction house researches rare stamps with a Claude agent that searches and fetches web pages. The backend is PHP, with a newer service in C#. Before moving off the Messages API loop, the lead developer wants search terms for any web-tool setting that will not survive.

Claude Managed Agents (beta, header `managed-agents-2026-04-01`) does not offer three web search and web fetch fields: `max_uses`, `citations` and `cache_control`. An agent that relies on them loses them in the migration. Their spelling depends on the SDK language:

| Field | Java, PHP | C#, Go |
| --- | --- | --- |
| `max_uses` | `maxUses` | `MaxUses` |
| `citations` | `citations` | `Citations` |
| `cache_control` | `cacheControl` | `CacheControl` |

The fields `allowed_domains`, `blocked_domains`, `max_content_tokens` and `user_location` do carry over, set once on the `web_search` and `web_fetch` entries of the agent toolset's `configs` array.